Priya runs IT for a furniture wholesaler on a Claude Team plan. A colleague heard that Claude could now work inside desktop programs, and Priya wanted to know whether staff could already use this without anyone telling her.

They could not. On November 20, 2026, Anthropic's Claude changelog announced that computer use was rolling out gradually, in beta, to Team and Enterprise plans. Computer use is the feature in which Claude takes screenshots and works in apps that a member approves in Claude Desktop. On these plans it stays off until an Owner or Primary Owner turns it on for the organization.

Two things therefore stand between Priya's colleagues and the feature: the gradual rollout has to reach the company, and someone with the Owner or Primary Owner role has to switch it on.